**Does Claude for Teachers cost anything?**

Not if you are a verified K-12 educator in the United States. Anthropic announced in its changelog that Claude for Teachers is free for that group. The offer has three conditions: you teach at the K-12 level (kindergarten through twelfth grade), you are in the US, and you have been verified as an educator. A teacher who meets them gets premium Claude capabilities, a library of teaching skills, and a link to evidence-based curricula at no charge.